**I'm writing a parser for the federation rules list call in the Claude API. Is the response a bare array?**

It is an object with two fields. The List Federation Rules endpoint (`GET /v1/organizations/federation_rules`, beta organization API) returns `data`, an array of `BetaFederationRule` objects, and `next_page`, which is either a string or null.

Read the rules from `data`, and let your type for `next_page` allow null. A string in `next_page` is an opaque cursor for the following page, which you send back in the `page` query parameter. A null value means that no more results remain.